# Worked Example: Why Four RAG Answers Passed or Failed

The Claude Cookbook guide "Retrieval augmented generation" (July 2, 2024) recorded an evaluation in which Claude 3.5 Sonnet judged answers written by Claude 3 Haiku against reference answers. Four verdicts show how that judge decided.

**Prerequisites for prompt engineering: failed.** The reference listed three things Anthropic recommends having first: a clear definition of success criteria, ways to test empirically against those criteria, and a first draft prompt to improve. The generated answer covered scoping use cases, designing integrations and preparing data. The judge found that the two answers discussed different things.

**Performance metrics: failed.** Accuracy, cost and speed were the right categories, but the numbers were wrong. The answer claimed 92% accuracy, $0.03 and 50ms. The reference had 89.01%, $0.0004 per request and 1.61 seconds at the 95th percentile.

**Role prompting: passed.** The reference said that a role given through a system prompt makes Claude's financial analysis more detailed, structured and actionable than it is without a specific role. The generated answer kept that point and added specifics, such as flagging CAC concerns.

**Success metrics: passed.** F1 score, accuracy, precision and recall were the quantitative metrics in the reference, with targets drawn from industry benchmarks, prior experiments, AI research or expert knowledge. The generated answer named F1 score and accuracy, cited benchmarks and prior experiments, and added response time and toxicity.

Across these cases the judge weighed substance over wording. Rephrasing and added detail were accepted when the core information survived with no critical omission or contradiction. Missing key points, a different topic or incorrect figures produced a failing grade.